**Q: One Claude Managed Agents session needs to run in a different region from the rest. Do I have to edit the shared agent?**

You can leave the agent alone. `agent_with_overrides` on `sessions.create` moves a single session to another inference geography, the region where its model requests are served, without editing the shared agent definition.

The target has to be an allowed geography. `inference_geo` accepts `"global"` and `"us"`, and both are bounded by the workspace's `allowed_inference_geos`, so the override cannot take a session somewhere the workspace disallows. In the Anthropic Python SDK, the session call is `client.beta.sessions.create`.